**Q: Upgrading a support bot from Claude Haiku 5.5 to Claude Sonnet 5.6. It forces a lookup tool on every turn. What's on my list?**

The forced tool call has to go: the Claude Haiku 5.5 checklist has you replace forced tool use with `auto` and strict tools. Two more steps apply to your starting model beyond the ones all migrations share. Replace any advisor that Claude Sonnet 5.6 rejects, and expect encrypted advice. Also limit batch requests to 128,000 output tokens.

Timing matters for a bot with live chats. If a step changes your tools or your system prompt, introduce it in new conversations and leave the ongoing ones as they are. These steps are for Messages API code; Claude Managed Agents has separate steps for moving an agent to a new model.